**Q: I'm new to all this and not technical at all. What has to be in place before I can have Claude produce a spec the way the AI-native SDLC playbook describes? Do I need a developer sitting next to me?**

You don't need a developer, because the requirements and design play in Claude Academy's AI-native SDLC playbook requires no engineering skill. The only infrastructure it lists is a product owner who has access to Claude.

There are two prerequisites. The first is an `intent.md` file, which records what is being asked for. The second is your organization's brand, security, compliance and UX policies, written as skills so that Claude can apply them as constraints while it writes the spec.